**Which requests reach the hook, and which host is exempt**

A request to a raw IPv4 address, an unencrypted HTTP call, and a connection to a port other than 443 all pass through the same filter on Claude Code's self-hosted Agent Proxy, while requests to `api.anthropic.com` are left out. Covered connections are decrypted by the proxy. A client tunnel that starts with a TLS handshake on a non-443 port avoids being counted as plain HTTP; without that handshake, plain HTTP is how it counts. The filter with this scope is the request hook, an optional executable named `request` that runs before Anthropic's check.